An instant and irreversible end to new connections is what retiring an MCP tunnel on Claude Platform produces. Such a tunnel (a research preview feature, available by requesting access) carries traffic to MCP servers hosted in your own private network. Once it is retired, it turns connections away right then, and the decision cannot be undone. The Claude Console control that does this is **Archive**, found in the tunnel's row menu on the MCP tunnels page.